**Does configuring the compaction edit send the beta header in Rust?**

It does not. In the `anthropic` crate for the Claude API, setting a beta field leaves the headers untouched, so a request with only a context management configuration goes out without the compaction header. Compaction, which is in beta, needs the header string `compact-2026-01-12` passed explicitly through `add_beta()`, alongside the edit passed through `context_management()`.

```rust
let params = MessageCreateParams::new("claude-opus-5-6", [BetaMessageParam::user("Hello")], 16000)
    .add_beta("compact-2026-01-12")
    .context_management(BetaContextManagementConfig::new().add_edit(BetaCompact20260112Edit::new()));
```

Send the result with `client.beta().messages()`.